Support tickets for Kenji's mobile MCP (Model Context Protocol) client all say the same thing: the connect screen spins forever. His logs show that the authorization server, which implements OpenID Connect (OIDC), rejected the app's automatic registration over its redirect URI, and his code swallowed the response.

The app uses Dynamic Client Registration, which obtains an OAuth client ID without user interaction. The MCP specification, version `2026-07-28`, says clients MUST be prepared to handle registration failures caused by redirect URI constraints when authorization servers implement OIDC. Such servers may enforce these constraints based on the `application_type` parameter. When a registration request is rejected, clients SHOULD surface a meaningful error to the user or developer.

Kenji replaces the endless spinner with a message explaining that registration was refused. Dynamic Client Registration is deprecated as of that version, with Client ID Metadata Documents recommended for new implementations.